**Agent pause: effects and limit**

Pause became available for agents in self-hosted Claude Managed Agents on December 9, 2026. A single request has two effects: it interrupts the sessions the agent is running, and it causes new work to be refused until you unpause the agent. There is a limit to keep in mind, which is that some work can continue while the pause is in place.